At the level of an individual Zoom Phone user, customized outbound caller ID numbers are handled by three calls. Removal is the `DELETE` operation `deleteUserOutboundCallerNumbers`, addition is the `POST` operation `addUserOutboundCallerNumbers`, and listing is the `GET` operation `listUserCustomizeOutboundCallerNumbers`. In the Zoom Phone API inventory kept by the Zoom plugin of anthropics/knowledge-work-plugins, their common endpoint is `/phone/users/{userId}/outbound_caller_id/customized_numbers`.